**Q: Our gateway reads Claude workspace limits by calling two endpoints and merging the results. I sent `include_inherited=everything` hoping to skip the merge and got a 400. What did I get wrong?**

The parameter is the right one, but it only takes a boolean, and any other value returns a 400 error. Send `true`:

```
/v1/organizations/workspaces/{workspace_id}/rate_limits?include_inherited=true
```

This is the workspace list endpoint of the Rate Limits API, which is part of the Claude Admin API. With the flag on, a single request reads the limits that apply to the workspace: the overrides stored on it and the values it inherits from the organization. The parameter is optional and defaults to `false`, in which case only overrides come back. Use Admin API credentials, because keys scoped to a single workspace don't work here.